Meta VR is a plugin listed in the Claude marketplace. It supplies agent skills for Meta VR and Horizon OS development. According to its listing, the plugin helps a coding agent with Meta VR app debugging, performance analysis and project setup. The listing also names Unity and WebXR workflows, Spatial SDK and Platform SDK integration, store submission checks, and metavr device workflows as areas where it assists the agent.